A bike-shop repair bot on Claude Opus 5.5 sizes its output cap to the length of a typical repair guide, and harder questions come back cut short. The developer had counted only the visible answer.

On the Claude API, `max_tokens` covers thinking and text together, and Claude doesn't write past it. Claude Opus 5.5 uses adaptive thinking by default, so its reasoning draws on the same allowance as the guide. The value needs room for both.

Two details matter once tools are involved. In a tool loop, such as repeated parts-catalog lookups, each request has its own `max_tokens` limit, so the number isn't a total for the loop. And a request with server tools can call the model more than once, which means that its `usage.output_tokens` can be higher than `max_tokens`. Cost tracking shouldn't assume that the reported figure stays under the cap.